Chart drawing in Claude Desktop comes from the tool `mcp__visualize__show_widget`, and memory outside the app's Code part goes by the name `mcp__memory`. An administrator of a third-party (3P) deployment blocks either one by adding its name to the key `disabledBuiltinTools`. That key leaves some plugin code and hooks running, so it is not a complete stop for them. A connector call made by a hook is blocked in Code and nowhere else.